"No media devices detected" is one of the problems in the Zoom plugin's Probe SDK troubleshooting guide, found in Anthropic's knowledge-work-plugins repository. It describes `requestMediaDevices` returning empty sets for mic, camera or speaker. Two of its checks concern the devices themselves. External USB or Bluetooth devices should be connected before the page loads. Virtual devices should have their drivers installed, and the browser should recognize those drivers.